**Why is the path missing from the destination URL in my Compliance API telemetry activities? Bug?**

It's an intended change. On December 16, 2026, two activity types in the Activity Feed of Anthropic's Compliance API began recording a shortened URL for each telemetry destination:

- `platform_telemetry_destination_created`
- `platform_telemetry_destination_updated`

These activities now keep only the scheme, the host, and any port, for example `https://collector.example.com`. Other parts of the URL, such as a path, are not recorded.

The change wasn't retroactive. Activities recorded before it keep the whole URL, so a feed that spans the date contains both forms. If your code matches old activities against new ones by URL, compare only the scheme, host, and port.